Product blurbs from suppliers are copied into the prompt of a furniture marketplace's shopping assistant. One blurb turns out to contain planted instructions telling Claude to steer buyers elsewhere. The developer hesitates to clean open chats, because altering their prompt would cost Claude its earlier reasoning.

Safety comes first. Preserved thinking on the Claude API normally means sending running conversations their last `system` and `tools` unchanged, but that never justifies continuing to send a secret, injected text or personal data that must be deleted. The text comes out of `system` and `tools` in running conversations too, and all their `thinking` and `redacted_thinking` blocks are deleted. Each block can repeat the text, and its contents cannot be read or edited.

Setting `prefix_mismatch_behavior` to `"drop_block"` is not enough, because it leaves those blocks in the stored history.